**Worked example: adult versus pediatric liver in Claude**

Claude Academy's genomic data analysis example follows a researcher whose colleagues published a single-cell dataset comparing adult and pediatric liver samples, with an emphasis on the immune system.

*The request.* The prompt described the attached dataset, moved the focus to parenchymal cells, and asked for specific outputs: a review of the differentially expressed genes, a heatmap, and the pathways or gene sets enriched in each sample. That combination of description, focus and named deliverables is what makes such a prompt effective.

*The analysis.* Claude examined the uploaded data, visualized expression patterns and performed pathway enrichment analysis to identify the biological processes enriched in each condition. It reported 1,999 pediatric-enriched genes and 817 adult-enriched genes. Measured in log2FC (log2 fold change), KCNA5 led the pediatric list at 24.9 and APOA4 led the adult list at 5.3. Extracellular matrix genes were 85% pediatric-biased, while CYP450/drug metabolism was 87% adult-biased.

*The files.* Claude generated five outputs:

| File | Contents |
|---|---|
| Heatmap | Top 50 genes from each group |
| Pathway analysis | Pathway enrichment comparison |
| Detailed summary | Gene statistics |
| Full pathway analysis | Complete pathway details |
| Pathway summary table | Summary statistics |

*Afterward.* None of these outputs is locked. Files that Claude creates in a genomic analysis are fully editable, so the researcher can download the heat maps, pathway comparisons and summary documents and keep working on them in whatever tools they prefer.